**Worked example: preparing for a meeting with the Affinity plugin for Claude**

Meeting preparation is one of the uses named in the Affinity listing in the Claude marketplace, which says users can prep with their "actual notes and interaction history." Suppose a user has a meeting tomorrow with a contact at a company involved in an active deal. The listing gives tool names without descriptions, so this example matches tools to needs by name.

1. **Who is involved.** For the company, the plugin has `get_company_info` and `get_company_list_entries`. For the contact, it has `get_person_info` and `get_person_list_entries`. The same group includes `get_relationship_strengths` and, for the user, `get_current_user`.

2. **Earlier meetings.** Two tools are named for meetings, `get_meetings` and `get_meetings_for_entity`, and a third, `get_transcript_fragments`, is named for transcripts.

3. **What has been written down.** Notes are covered by `get_notes`, `get_notes_for_entity` and `get_entities_attached_to_note`. Reminders have `get_reminders`.

4. **Field data.** The entity field tools come as a pair: `get_entity_fields` and `get_entity_field_values`.

5. **After the meeting.** The note and reminder group also contains two tools named for creating something new, `create_note` and `create_reminder`.

Preparation is one of three activities that the listing describes. The other two are searching contacts, companies and deals, and updating records as deals progress.